Getting access to Enterprise Frontier Safeguards (EFS), in beta on Claude Platform on AWS, means workspaces configured to retain data may keep copies of API requests and responses. This holds whether a workspace uses Anthropic-managed storage or your own bucket. Your team can read a copy in only two cases: you connect **Safety Case and Transcript storage**, or Anthropic flags the copy for your review. Copies already kept stay in place when you later reconfigure workspace or organization settings.